Usage that would cost $100 through dynamically routed access to Claude on Amazon Bedrock costs $110 when data routing through specific geographic regions is guaranteed. That 10 percent difference separates Bedrock's two endpoint types. The higher-priced one, with the routing guarantee, is the regional endpoint; the lower-priced one, which routes dynamically for maximum availability, is the global endpoint. This split applies starting with Claude Sonnet 4.5, Claude Haiku 4.5, and Claude Opus 4.5.